**Q: Which other skills does deal-team-summary connect to?**

It has two handoffs inside the corporate-legal plugin of Anthropic's anthropics/claude-for-legal repository, one inbound and one outbound. On the inbound side, deal-team-summary reads the accumulated findings from the diligence-issue-extraction skill, and those findings are what it condenses into a briefing for the deal team. On the outbound side, it feeds the closing-checklist skill: any "decision needed" items that resolve into closing conditions go on the checklist. The handoff covers the decision items that become closing conditions, rather than every decision listed in the brief.